**Two ways to constrain a roadmap: dates versus decisions**

The description of Will Larson's webinar "How to Roadmap with Decisions Rather Than Dates" contrasts an established way of leading engineering organizations with a newer one.

*Constrained by dates.* According to the description, this is the model behind many of the "best practices" of engineering leadership. The things being managed are dates, timelines and priorities.

*Constrained by decisions.* Here the limit on the roadmap is decisions instead of the calendar. The description says this approach is "increasingly possible," and it ties that claim to improvements in AI harnesses over the past two years. How to move toward operating as a decision-constrained engineering organization is the subject of the session.

Several of the webinar's topics show what the decision-constrained side involves:

- **Fewer approval gates.** A cross-functional approval gate is a point where work waits for sign-off from another function. The session covers minimizing these gates with clear interfaces that can be automated. Its example is Linear issues being resolved automatically by an internal harness.
- **Fewer open decisions.** Rapid prototyping and feature flagging (putting a feature behind a switch that turns it on or off) are presented as the way to eliminate most open decisions. The claim is "most," not all.
- **Fast escalation.** Where the session's other tools, namely AI discovery, automatable interfaces, prototyping and feature flagging, don't suffice, the webinar covers escalating quickly.